# Decision guide: is fine-grained tool streaming right for this tool?

Fine-grained tool streaming, part of Claude Platform, passes a tool's input to your client while Claude is still generating it, skipping server-side buffering and JSON validation. Four questions settle whether to enable it with `eager_input_streaming`.

**Does latency matter for a large parameter?** The benefit is an earlier first fragment for big values like documents or code blocks, so latency-sensitive applications with such inputs are the fit.

**Is the tool strict?** If so, the gain is less certain. A strict tool's input may still come in larger parts, or in one piece at the end of the call, with the feature on.

**Is your platform covered?** The feature is stable on:
- Claude API
- Amazon Bedrock
- Amazon Bedrock (bedrock-runtime)
- Claude Platform on AWS
- Claude Models on Google Cloud (Anthropic managed)
- Claude Models on Google Cloud (Google managed)
- Microsoft Foundry

It is also eligible for zero data retention (ZDR), although restrictions apply to Covered Models.

**Is your model supported?**

| Family | Model IDs |
|---|---|
| Fable | `claude-fable-5-2`, `claude-fable-5-1`, `claude-fable-5` |
| Mythos | `claude-mythos-5-2`, `claude-mythos-5-1`, `claude-mythos-5`, `claude-mythos-preview` |
| Opus | `claude-opus-5-6`, `claude-opus-5-5`, `claude-opus-5`, `claude-opus-4-8`, `claude-opus-4-7`, `claude-opus-4-6`, `claude-opus-4-5-20251101` |
| Sonnet | `claude-sonnet-5-6`, `claude-sonnet-5-5`, `claude-sonnet-5`, `claude-sonnet-4-6` |
| Haiku | `claude-haiku-5-5`, `claude-haiku-4-5-20251001` |

The choice is made per tool. Set the field to `true` on the user-defined tools that pass these checks, and stream the request.